**Q: How much can an srt-proxy allow verdict change a request's headers? And if I strip `x-api-key`, does `X_API_KEY` slip through?**

It doesn't slip through. On an `allow` from the decider, Anthropic Sandbox Runtime's `srt-proxy` forwards the request after removing the names in `removeHeaders` and setting those in `setHeaders`. Names match case-insensitively, with `-`, `_` and `.` treated as one character, so every spelling the client sent is removed.

Two limits apply. An allow may not set or remove a framing header: `host`, `content-length`, `transfer-encoding`, `connection`, `upgrade`, `te`, `trailer`, `keep-alive` or `proxy-connection`. It also may not set a credential header except through the verdict's `cred` and `credential` fields.